Owen has finished entering his company's Claude Code settings in the Enterprise Admin Console and would like one small team to try them before the other engineers do.

The control he needs is the **Allow sign-in from Claude Code in terminals and IDEs** switch, and a pilot group should come first where possible. If his organization has a parent organization, he goes to **Organization settings > People > Permission policies**, opens the group's policy, turns on the switch in the **Claude Code** section, and clicks **Save changes**.

To open sign-in to everyone, he goes to **Organization settings > Products > Claude Code**, turns on the switch, and clicks **Save changes**. A different step applies if the sign-in flow of his gateway or Amazon Bedrock proxy is `broker`.